**Turning Claude off in channels**

Turning Claude off in channels is an action available to an Owner or a Claude Tag admin. It is separate from **How Claude participates**, the Claude Tag setting that each Slack channel has for controlling when Claude replies to that channel's messages. The two are different controls.